**Q: We keep the Office Store turned off. I deployed the Claude add-in for PowerPoint as an admin, thinking that would bypass the setting, yet users don't see it. What now?**

An admin deployment doesn't reliably get around that setting. In organizations that have disabled "Let users access the Office Store", admin-deployed add-ins, including Claude for PowerPoint, may not appear for users. The workaround is to deploy with the custom manifest, an XML file that you upload in the Microsoft 365 Admin Center as a custom app. Download it from this address and save it to a secure location:

```
https://pivot.claude.ai/manifest-powerpoint.xml
```

The upload then happens under Settings, Integrated apps, "Upload custom apps".